List Telemetry Destination Workspaces is a beta Claude API endpoint that returns the workspaces on a telemetry destination's workspace list, with the newest entry first.

```
GET /v1/organizations/telemetry_destinations/{destination_id}/workspaces
```

A telemetry destination is an OpenTelemetry destination registered for the organization, and `{destination_id}` identifies it in the path. Destinations with `include` or `exclude` coverage have a workspace list, and this endpoint is the way to read it.